Job seekers rehearse mock interviews with a Claude-powered practice bot written in PHP. Its service container registers one shared tracking object for backup-model retries and hands it to every interview, which looked tidy to the author.

That scope is wrong. The object is `BetaFallbackState`, the Anthropic PHP SDK's state holder for `RefusalFallbackMiddleware`, the middleware that retries refused `->beta->messages` calls on providers without server-side fallback support. Its scope is the conversation, so code creates one per conversation, which here means one per interview. It is passed under the `fallbackState` key of `requestOptions`.

```php
use Anthropic\Lib\Middleware\BetaFallbackState;

$state = new BetaFallbackState(); // created when this interview starts

$message = $client->beta->messages->create(
    model: $modelId,
    maxTokens: 16000,
    messages: $interviewMessages,
    requestOptions: ['fallbackState' => $state],
);
```

The middleware itself is given to the client. `MantleClient` and `Foundry\Client` users write their own retry instead.